# How to write the token function for the Zoom Cobrowse SDK

A token server for generating JWTs (JSON Web Tokens) is one of three things that the Zoom Cobrowse SDK integration requires, according to the get-started guide in the Zoom plugin from Anthropic's `knowledge-work-plugins` repository. The other two are SDK Universal Credit on the Zoom account and an SDK Key with its SDK Secret.

**1. Keep generation on the server.** The guide says to generate JWTs server-side in order to protect the SDK Secret. Its example uses the Node.js `jsonwebtoken` library.

**2. Compute the times.** The `iat` field is the current time in seconds, and `exp` is that value plus 3600. A token from this example therefore lasts one hour.

**3. Assemble the payload.** Six fields go in: `user_id`, `app_key`, `role_type`, `user_name`, `iat` and `exp`. The `app_key` field holds the SDK Key.

**4. Sign it.** The payload is signed with the SDK Secret using the `HS256` algorithm.

The complete example function reads:

```javascript
const jwt = require('jsonwebtoken');

function generateCobrowseToken(userId, userName, roleType) {
  const iat = Math.floor(Date.now() / 1000);
  const exp = iat + 3600; // 1 hour
  
  const payload = {
    user_id: userId,
    app_key: SDK_KEY,
    role_type: roleType,  // 1 = customer, 2 = agent
    user_name: userName,
    iat: iat,
    exp: exp
  };
  
  return jwt.sign(payload, SDK_SECRET, { algorithm: 'HS256' });
}
```

The caller passes three arguments, which fill `user_id`, `user_name` and `role_type`. The function supplies the remaining three fields itself.